**Watching agent events live in the terminal**

A turn of the hosted research agent in the "Hosting your agent" cookbook can take a while: two sample turns on `claude-sonnet-4-6` ran about 21 and 27 seconds. The Python Claude Agent SDK server streams tool calls and text during that time. Seeing them as they come in requires curl not to buffer its output, and the option that disables buffering is `-N`:

```bash
curl -N -s -X POST http://localhost:8000/sessions/demo-1/messages \
-H 'Content-Type: application/json' \
-d '{"prompt":"Summarize what we have discussed so far."}'
```